**Q: We've shipped a few integrations, and now we're building one on Zoom. How broad should our permission request be, and which access checks are worth recording?**

Keep the request narrow and record every decision. The authorization-patterns reference in the partner-built Zoom plugin, found in Anthropic's knowledge-work-plugins repository, advises following the principle of least privilege, which it defines as requesting only needed scopes. Scopes are the OAuth permissions attached to a token, so an integration that reads meeting details but never touches recordings would ask for `meeting:read` and leave out `recording:read`.

On record keeping, the same reference recommends audit logging of all authorization decisions, which covers allowed requests as well as denied ones. Both practices apply to the authorization logic in your own backend and do not describe Zoom's internal mechanisms.